A property manager named Glenn compares appliances whenever a rental unit needs a new one, and he retypes the same request to Claude each time. A friend mentioned saving workflows as skills, but Glenn's copy of Claude in Chrome still shows the classic side panel.

Claude in Chrome, the browser extension for paid plan subscribers, gives users in his position their own route. Those who still have the classic side panel can save a workflow as a shortcut, meaning a saved prompt, instead of as a skill.

Glenn finds the earlier prompt that produced a good appliance comparison and clicks the shortcut icon below it. The condition matters: this icon method is for the classic side panel. Otherwise, the way to keep a workflow is to ask Claude to save it as a skill and select it later by typing "/".